Whenever a request is refused, a food-delivery dispatch service sleeps for a fixed ten seconds and tries again. Its raw HTTP calls to Claude Managed Agents sometimes fail a second time, and the developer has been guessing at better delays.

The API states the delay itself. Exceeding a Managed Agents (beta) rate limit returns HTTP `429`, a `retry-after` header with the number of seconds to wait before retrying, and a body in the standard error format:

```json
{
  "type": "error",
  "error": {
    "type": "rate_limit_error",
    "message": "Description of what went wrong"
  },
  "request_id": "req_011CRv1W3XQ8XpFikNYG7RnE"
}
```

A hand-written client should read `retry-after` on a `429` and wait that many seconds. The alternative is to make the calls through the Anthropic SDK, for example `client.beta.sessions.create` in Python or TypeScript, because the SDK reads the header and retries automatically.